**Worked example: one rejected image, two threads**

Consider a Claude Managed Agents session with async tools (beta, header `managed-agents-2026-04-01`). The agent on the primary thread has scripts open, and so does a subagent on its own thread. Scripts are what make the tool calls in such a session. Suppose a turn ends with an `exhausted` error, which is a `session.error` event with `retry_status` of type `exhausted`, because the Messages API can't accept an image.

**If it happens on the subagent's thread,** the error isn't a stop. The server ends that thread's scripts and closes their open calls, including calls that wait on you. A built-in tool call gets an `agent.tool_result` event with `is_error` set to `true`.

**If it happens on the primary thread,** the error is a stop, because there it is treated as an `exhausted` error from a model request. At that kind of stop, new calls can run and your next message leaves scripts open.

Replace the image with a document, a URL, or a file, and the split is the same: script-ending on a subagent's thread, a stop on the primary thread.

Now change the error. The two causes of `model_request_failed_error` listed on the Managed Agents errors page are also stops on the primary thread. Each is an `exhausted` error from a model request.

The distinction decides what happens to work in progress. Scripts outlive most stops and continue with no time limit, while an error that isn't a stop ends them.